`/claude-api cost-optimize` is a workflow that begins with where the money goes in a Claude-powered app, whereas `/claude-api hillclimb` begins with the eval's failures. It reuses the existing eval to check that quality holds. The final report of a hill-climb names it as a next step under two conditions: the goal of the climb was neither cost nor latency, and cost still matters to the user.